Whether a session already exists determines how a rate limit plays out for a cron-scheduled deployment in Claude Managed Agents (beta). Once a session is underway, it deals with rate limits on its own API calls. If the limit hits the trigger instead, no session is created for that occurrence and nothing is retried, so a weekly job waits until the following week's slot for its next scheduled attempt. That second case is logged right away as a failed deployment run with the error type `session_rate_limited_error`.